A delegate, in the Smart Reports activities of the Compliance API (GET `/v1/compliance/activities`), is a member whom the organization allowed to run reports on a limited scope. For a report that the delegate ran, the feed records the same management actions from the delegate as from an organization admin: archiving it, renaming it, permanently deleting it once it is archived, changing who it is shared with, and submitting feedback on it.